**Questions and answers: reaching Cloud SQL for SQL Server from the Claude marketplace**

*Is there a plugin in the Claude marketplace for Cloud SQL for SQL Server?*

Yes. The marketplace has a plugin named Cloud SQL SQL Server, and connecting to Cloud SQL for SQL Server is the function that its listing describes.

*Has Anthropic verified it?*

The Cloud SQL SQL Server listing carries the label "Anthropic verified", which appears beside the plugin's description.

*Where can the listing be found?*

It sits among the marketplace's plugin pages on claude.com, at https://claude.com/marketplace/plugins/cloud-sql-sqlserver. The identifier at the end of that address is `cloud-sql-sqlserver`.

*How many installs does it have?*

The marketplace page for Cloud SQL SQL Server showed 406 installs when the listing was recorded.

*Why do the two names differ?*

One names the plugin and the other names what it connects to. Someone looking for the plugin by title should look for Cloud SQL SQL Server, while Cloud SQL for SQL Server is the target named in the description, "Connect to Cloud SQL for SQL Server".